**Q: For debugging I want the full, unedited chain of thought from Claude Mythos 5. Which setting exposes it?**

None does. On Claude Mythos 5 and Claude Fable 5, launched June 9, 2026, the raw chain of thought was never returned. What you could get was a readable summary of the thinking, and you had to ask for it by setting `display` within the `thinking` parameter:

```
display: "summarized"
```

Without that, `thinking.display` defaulted to `"omitted"` and the response carried no readable thinking summaries. That default matched Claude Opus 4.8, Claude Opus 4.7, and Claude Mythos Preview, so code already requesting summaries from those models follows the same pattern.